# Questions and Answers: Sandbox Prompts, Hooks and Auto Mode in Claude Code

These answers cover three changes to how Claude Code, Anthropic's agentic coding tool, allows, blocks or checks actions, made in versions 2.1.354 and 2.1.358.

**Can a sandboxed command be made to wait for approval before opening a path?**
Yes, from 2.1.354. That version added `sandbox.filesystem.ask`, which names paths that stay closed to sandboxed commands until you allow them on a prompt.

**Why can't a `SubagentStop` hook block structured output any longer?**
Version 2.1.353 had let these hooks block structured output or read it in `last_assistant_message`, and 2.1.354 reverted that change. Both abilities, blocking and reading, were part of the revert.

**What should replace such a hook?**
Anthropic's changelog directs users to a `PreToolUse` hook on `StructuredOutput`.

**How does auto mode on Windows treat an `rm` whose target isn't written out?**
Since 2.1.358, it checks the command instead of asking or refusing. The improvement concerns `rm` run in Git Bash, and the example given for it is this one:

```bash
cd out && rm -rf *
```

**Does the `rm` improvement cover other operating systems?**
The 2.1.358 changelog entry is marked for Windows and describes Git Bash only. It was the single change listed for that version.